**New admin here. Where do I find the Claude Tag settings for one particular Slack channel?**

Go to `claude.ai/admin-settings/claude-tag`, look under **Claude's access**, open the **Channels** tab, and select the channel. If the list is long, search for the channel by name. Workspaces are opened from the same tab.

Every workspace and channel page carries two controls. One is an enable switch that turns Claude on or off in that place, and the other is the **Claude Tag version** setting. Your plan matters, though: on the Team plan, a single switch on the **Slack** page normally replaces both controls, so you may not see them unless your configuration can't be expressed as one on-or-off choice.